A grant writer benchmarking his report-formatting skill notices three odd checks. One passes every time no matter what, one never passes, and one flips back and forth between runs. He wonders whether these say anything about his skill.

The skill-creator plugin's analyzer agent examines each expectation, meaning each check applied to the output, across all runs in the `with_skill` and `without_skill` configurations. An expectation that always passes in both configurations may not differentiate skill value, as in the sample note "Assertion 'Output is a PDF file' passes 100% in both configurations - may not differentiate skill value". One that always fails in both may be broken or beyond capability. A highly variable one points to a flaky expectation or non-deterministic behavior.

His three checks match those three patterns, and the first two readings are hedged with "may".